```text
Not signed in to the Cloud gateway — run /login.
```

This Claude Code error appears on model requests when administrator policy requires the Claude apps gateway but the session holds no gateway sign-in. One example of a cause is that the policy reached the machine and the user hasn't run `/login` since then. To recover, run `/login` and finish signing in on the **Cloud gateway** screen.